**Delivering several skills as one package**

A communications director, Leila, has separate skills for brand colors, press releases and plain language. She would rather hand her administrator one file than three.

In Claude for Government, several skills are distributed together by bundling them in a plugin. The smallest valid package is a zip with the manifest at `.claude-plugin/plugin.json` plus a skill folder under `skills/`, for example `skills/brand-guidelines/` holding `SKILL.md` and `palette.csv`. The manifest can be:

```json
{"name": "acme-skills", "version": "1.0.0", "description": "Agency writing skills"}
```

Each skill is one folder holding a `SKILL.md` whose frontmatter carries a `description` and a `name` that matches the folder name, with any reference files beside it. Leila adds one folder per skill. An upload containing scripts or binary assets is rejected, even though the skill authoring guide describes them.